In the 1Password integration for Claude, a beta feature on Mac, 1Password does the filling rather than Claude. It enters the login or one-time code outside Claude's view. Access is also limited in time: it is tied to the browser task that needed the sign-in, and it ends when that task ends.